**From first Doc to later revision: the order of work**

The `claude-artifact.md` guide in Anthropic's k12-lesson-plan-creation skill (anthropics/k12-teacher-skills) sets a sequence for Claude. Lesson content lives in `lesson.json`, and it is rendered as Claude Docs and as artboards, one per printed page, on a Design canvas.

**Writing.** The lesson plan Doc comes first and is read back before the rest are written. Each Doc's title gives the lesson and the document's name, and its content matches `lesson.json` in full and in order, including a phase heading's minutes and any `number_line` as a picture. A document whose Doc can't be created becomes Design pages, with no mention of Docs to the teacher.

**Checking.** Claude compares Docs and artboards with `lesson.json` and fixes any mismatch. Student pages must set the plan's tasks, matching in count, numbers, reading level and level of thinking. Whatever a student page uses is named in the materials list and in the phase that uses it. The exit ticket reads the same everywhere, and figures the plan mentions are visible in the Doc or on the Teacher figures page.

**Handing over.** Claude says plainly what it made and where, gives the links, explains that the teacher can print after exporting to PDF, and asks for changes. Tools and formats go unmentioned.

**Revising.** `lesson.json` changes first. In a Doc, only the requested part is edited, and text that differs from what Claude wrote is a person's change, left alone unless it is the part Claude was asked to change. On the canvas, Claude reads each affected artboard, keeps the teacher's edits, changes only what was asked and never recreates the canvas.